**Four actions that are newer than the backup and don't survive**

Suppose an operator force-stops a session, archives another, deletes a third, and pauses an agent, all after last night's backup. If that backup is then loaded into a self-hosted Claude Managed Agents server, none of the four actions remains in effect, because a database restore undoes them. The remedy is to hold sandboxes back from starting while you redo each action. Have a terminal and an administrator's credential ready first, with the same setup that agent pausing uses.